**Timeline: Claude Code from 2.1.305 to 2.1.308**

Anthropic's Claude Code changelog goes from 2.1.305 to 2.1.307 and then to 2.1.308. Selected entries follow in release order.

**2.1.305**

- Linux sandboxing gained a setting, `sandbox.allowNestedUserNamespaces`. It lets sandboxed commands create user namespaces, and the changelog gives Chromium and rootless podman as the cases. The entry carries a warning: this lets those commands get around the sandbox's file protections.
- Code Review, in which Claude reviews pull requests, changed how it begins a repeat review. While blocking findings from an earlier review remain open, a re-review no longer opens with LGTM ("looks good to me").

**2.1.307**

- The `/claude-api` skill gained `/claude-api api-version`, a command that moves Claude API code to API version `2026-10-21`.
- Telemetry gained `claude_code.safety_event`. This OpenTelemetry event is recorded for every tool call that the sandbox, a hook, a safety check, auto mode or a permission rule stopped, prompted or sent back.
- Fork subagents, helper agents that can be launched together, started receiving word of which launch belongs to each of them. The changelog says that this makes forks "much less likely to try to start each other's work."

**2.1.308**

- The only entry reads "Bug fixes and reliability improvements."

Two of these entries mention the sandbox. The 2.1.305 setting loosens what it enforces on Linux, and the 2.1.307 event reports the tool calls that it and the other controls intervened in.